**Finding migration errors while still on Claude Opus 5.5 or Claude Fable 5.1**

Mid-conversation edits that would trigger 400 errors on Claude Fable 5.2 can be located before any production request goes there, using the model already deployed. One case escapes that approach. When an MCP connector server's tool list isn't pinned and differs from one request to the next, thinking blocks from Claude Opus 5.5 and Claude Fable 5.1 don't treat the difference as an edit, whereas Claude Fable 5.2 blocks do. Such setups should target `claude-fable-5-2` as well. The procedure in both runs is the prefix check failure test.